**Pattern: an interactive cost explorer on the Claude Enterprise Analytics API (Python)**

A cost explorer lets a viewer tick products, switch the grouping, and scroll for more rows. Each control maps to a query parameter on the cost and usage endpoints, where a pagination cursor (the marker for the next page) is bound to the query that produced it. Sending an old cursor after a change to `products[]`, `group_by[]`, `order_by`, the date range, or any filter yields a 400 error.

The pattern keeps the query and its cursor in one object, so that a new query always discards the cursor:

```python
class Explorer:
    def __init__(self):
        self.params, self.cursor, self.rows = [], None, []

    def set_query(self, products, group_by):
        self.params = [("products[]", p) for p in products]
        self.params += [("group_by[]", g) for g in group_by]
        self.cursor = None   # start over at the first page
        self.rows = []
```

The parameters are pairs rather than a dictionary of single values, because list parameters repeat once per value. Ticking chat and Claude Code produces `products[]=chat&products[]=claude_code`. Set the `anthropic-version` header in the shared HTTP layer, since it goes on every request.

Each grouping also needs an "unattributed" label:

- Grouped by `product`, rows without a known product have `product: null`.
- Grouped by `model`, rows such as code execution and some flat fees have `model: null`, and possibly `context_window: null`.
- For a range reaching back before November 1, 2026 (UTC), some model-less rows read `"no-model"`. Display them under the same label as `null`.